# Questions and answers: which identity does Claude Code use behind an LLM gateway?

**What is an LLM gateway?**
It is a proxy operated by your organization that sits between Claude Code and the model provider.

**I have a personal claude.ai login. Does Claude Code still use it?**
Not while a gateway credential from your organization is active. During that time the gateway credential takes the place of your claude.ai login.

**How can I see which one my session is using?**
Run `/status` in a Claude Code session and read the **Status** tab. A gateway credential is confirmed active when an `Auth token` or `API key` line names `ANTHROPIC_AUTH_TOKEN`, `ANTHROPIC_API_KEY`, or an `apiKeyHelper`. A `Login method` line naming a claude.ai account, with no gateway credential on any other line, means you still have to set the credential.

**My gateway key is in `ANTHROPIC_API_KEY`. Is that enough?**
Check `/status` for an `Unused API key` line. That line tells you the session is not using the key held in `ANTHROPIC_API_KEY`. If the unused key is the one for your gateway, enable the **Use custom API key** option, which you find in `/config`.

**Why does my Status tab have a `Gateway sign-in` line?**
Claude Code displays it when your organization has you sign in with your company account.

**That line says `not signed in`. What do I run?**
Run `/login` in Claude Code.